**Q: If I give math-proof siege a problem that turns out to be easy, will it take shortcuts? And do I have to sit around to answer its questions?**

The skill rules out both. The siege skill in the math-proof plugin for Claude Code tells the orchestrating session, the one that launches the judge and worker sub-agents, to run the protocol's steps exactly and keep the files in order. It must act on the one mechanical verdict that the bookkeeping script prints, and it must "never skip, merge or reorder steps because the problem looks easy or hard."

As for your presence, the instruction reads: "Work unattended to the end: there is nobody to answer questions." The skill's frontmatter also lists AskUserQuestion among its disallowed tools.